**Q: Any number on how much the August 2026 Claude Tag update helped?**

Yes, about 30%. Anthropic said its August 13, 2026 update made Claude roughly 30% better at determining when, and when not, to respond proactively in Slack. Claude Tag is the product that adds Claude to a Slack channel, and a proactive response is one Claude gives without being @-mentioned. The figure is Anthropic's own, and it covers judgment in both directions: speaking up and staying quiet. Anthropic attributed the gain to Claude using context from across the channel, its memory and users' standing instructions, where previously it saw only one message at a time.